To keep transcripts tidy, a language-exchange app runs a cleanup step that fixes typos in a learner's past messages before sending the conversation back to Claude Fable 5.2 (`claude-fable-5-2`). The developer assumed that correcting old text was harmless, since the meaning hardly changes.

Preserved thinking makes it matter. Claude Fable 5.2 always uses adaptive thinking, so its conversations involve thinking blocks, the parts that hold the model's thinking. Under preserved thinking, editing earlier turns of a conversation invalidates thinking blocks. A typo fix in a past message is an edit to an earlier turn. To keep thinking blocks valid, the app should send earlier turns unchanged and apply its cleanup only to the copy shown on screen. Anthropic's "Preserved thinking" guide, at https://platform.claude.com/docs/en/build-with-claude/preserved-thinking, explains the behavior.